Ingrid administers developer tooling at a company that runs its own git server. A colleague who wanted to review change 57 in a separate checkout ran `claude --worktree "#57"` and got a message beginning `Cannot use PR/MR #57`.

Claude Code chooses where to fetch a change by looking at the host of `origin`. On GitHub Enterprise, self-managed GitLab, or any other host besides github.com and gitlab.com, the form of the argument matters. A pull request URL makes Claude Code use `pull/`, and a merge request URL makes it use `merge-requests/`. A `#` number doesn't say which kind it is, so Claude Code takes whichever of the two exists.

The two can also both exist at different commits. In that case, the step to take is to follow the `Cannot use PR/MR #<number>` message, which is what Ingrid tells her colleague to do.